**An official plugin won't install because its catalog is missing**

Installing a plugin from the official catalog in Claude Code requires that catalog, called a marketplace, to be registered on your machine. If it isn't, typing `/plugin install <plugin>@claude-plugins-official` ends with the message `Marketplace "claude-plugins-official" not found`. The repair takes two steps inside the session. First, add the marketplace with its GitHub `owner/repo` shorthand:

```text
/plugin marketplace add anthropics/claude-plugins-official
```

Second, run the same install line you tried before.